An accounting-software company caps spending per customer session on its self-hosted Claude Managed Agents server. A developer tracks costs in a spreadsheet because the company's rates for one model differ from list prices and it also wants to count running time.

The server computes a session's cost for session budgets from two settings. `pricing.models`, available only in the settings file, maps a model ID to `input` and `output` prices in US dollars per million tokens. It defaults to Anthropic's list prices as of the server's release, and models left out keep those defaults, so only the differing model needs an entry.

`pricing.session_runtime_per_hour` (`CMA_PRICING__SESSION_RUNTIME_PER_HOUR`) is the US dollar price for each hour that a session runs, and its default is `"0"`. Prices in the file go in quotes.